Two kinds of handling can touch a prompt sent to the Claude Messages API. Automated safety systems process it inside a secured pipeline where nobody has interactive access, so no human view is reported. A reviewer who views it through Anthropic's internal tooling triggers an event, since tools that reach covered content emit one per view. Those human-view events are the `anthropic_access` activities of Access Transparency, which records automated action only as a `cmek_preserve` preservation event.